Keiko maintains software for an appliance repair firm with thousands of pages of manuals, service bulletins, and technician notes. She wants Claude to answer technicians' questions from this material, and her current trick of pasting in whichever chapter seems relevant doesn't scale.

The pattern she needs is retrieval-augmented generation (RAG), and the Claude Academy course "Building with the Claude API" has a section on it called "RAG and Agentic Search." It is an implementation guide for production RAG systems and covers four topics: text chunking, embeddings, hybrid search with BM25, and multi-index architectures. By the end of the course, a learner should be able to build RAG systems with chunking, embeddings, and BM25 search, which would take over from Keiko's manual chapter picking.

The course requires Python proficiency and an Anthropic API key, and it is marked as retiring soon.